A home-renovation planner keeps each project's back-and-forth with Claude in a message thread and uses strict tools (`strict: true`, input matched to a schema) to add line items to an estimate. After a response ends with `schema_enforcement_failed`, which models later than Claude 5.5 can return when output doesn't match the schema, the developer simply ignores it on the client and carries on in the same thread.

Ignoring it isn't enough with message threads on the Claude API, because the failed response can stay in the thread. The fix is to start a new thread without that response and send the request again in a new create request.

Streaming needs its own handler. On a message thread, a stream that has already sent part of a strict tool call ends with an `error` event, so the planner must treat that event as a possible ending.